# The Retrieve API Key Endpoint in the Claude Admin API

Retrieve API Key, an endpoint of Anthropic's Admin API, describes one API key that belongs to your organization. You supply the key's ID, and the response contains information about that single key. Two rules govern every call. The caller needs an Admin API key, and the response never includes the secret value of the key being looked up.

## Request

The endpoint is a `GET` request on `https://api.anthropic.com`:

```
GET /v1/organizations/api_keys/{api_key_id}
```

Its one path parameter, `api_key_id`, is a string holding the ID of the key to describe. The ID is an identifier for the key and is a different thing from the key's secret value.

## Response

The return type is a `BetaAPIKey` object. In the example 200 response, the object labels itself with `"type": "api_key"`, and its `id` carries the prefix `apikey_`, as in `apikey_01BcDeFgHjKmNpQrStUvWxYz`.

That example response has eleven top-level fields:

| Field | Shape in the example |
|---|---|
| `id` | string |
| `created_at` | timestamp string |
| `created_by` | object |
| `expires_at` | timestamp string |
| `key_type` | string |
| `name` | string |
| `partial_key_hint` | string |
| `principal` | object |
| `scope` | object |
| `status` | string |
| `type` | string |

Three of the eleven are nested objects, and the remaining eight are strings. All of them describe the key, and none of them holds its complete secret value.